Priya maintains a skill that fills in PDF forms, and her team lead asks how long a test run took and how much of that went to grading. The skill-creator skill, in Anthropic's claude-plugins-official GitHub repository, keeps that answer in `timing.json`, which records wall clock timing for a run. She finds it at `<run-dir>/timing.json`, inside the directory of the run in question.

The schema's example shows all nine fields:

```json
{
  "total_tokens": 84852,
  "duration_ms": 23332,
  "total_duration_seconds": 23.3,
  "executor_start": "2026-01-15T10:30:00Z",
  "executor_end": "2026-01-15T10:32:45Z",
  "executor_duration_seconds": 165.0,
  "grader_start": "2026-01-15T10:32:46Z",
  "grader_end": "2026-01-15T10:33:12Z",
  "grader_duration_seconds": 26.0
}
```

The executor agent and the grader agent each get a start time, an end time and a duration in seconds. Priya reads `grader_duration_seconds` for the grading part and `executor_duration_seconds` for the execution part.